Catching gateway configuration problems earlier was the effect of three changes in Claude Code 2.1.334. If a managed MCP server contains a `${...}` placeholder that Claude Code would pass on exactly as written, the Claude apps gateway prints a warning when it starts. A bad managed policy is reported during startup, ahead of the connection to Postgres. To test a config file with no start at all, an operator runs the new command `claude gateway --config <file> --check config`.